**Q: I've always assumed the Anthropic PHP SDK makes you dig through a failed response by hand to learn what went wrong. Is there anything more structured?**

There is, from version 1.5.0 of the Anthropic PHP SDK (2026-11-04). That release added exception classes for HTTP statuses and for API error codes, so a handler can catch a specific kind of failure. It also added four methods to `APIStatusException`:

- `getType()`
- `getAPIMessage()`
- `getErrorCode()`
- `getDetails()`

On the API types side, 1.5.0 added error details types and new error type values. If these methods are missing from `APIStatusException` in your project, check whether the installed SDK is older than 1.5.0.